A process engineer is quoting a new revision of a bracket, but the only list of operations on file was written for the previous revision. He suggests dropping the revision letter so that the records line up.

The data-consolidate skill in the Claude for Manufacturing plugin offers no such fix. A routing, the sequence of operations for a part, written for a different revision from the one being quoted or held as current is a *routing revision mismatch*, mismatch class 4. For routings, class 4 has no automatic fix, because stripping the revision to force a join would price the new revision on the old one's operations.

A second routing finding is named separately. Where the item master does not hold the part at all, the routing is an orphan, class 1, reported as *routing with no matching part*. Both are detailed in `reference/mismatch-classes.md`.